**Worked example: recovering from a bad turn in Claude Code**

Priya has spent a long Claude Code session tracking down an intermittent test failure. She asks for a fix, and the proposed change targets the wrong module. No error appears.

Her first impulse is to reply, "No, not that file." She rewinds instead, because a correction typed into the thread leaves the wrong attempt in context, where it can anchor later answers. Rewinding steps the session back to before the bad turn and usually works better. She presses Esc twice; running `/rewind` would do the same job. Then she rephrases with more specifics, naming the failing test and the module she suspects.

The second answer is on target but shallow, so she inspects the session. `/context` reports how full the context window is, and hers is close to capacity. She has just finished investigating and is about to begin the fix, which is a natural breakpoint, so she runs `/compact`. Had she wanted a fresh start, `/clear` would have been the command.

Next she runs `/effort` to see the current reasoning level. She checks rather than guesses, since default levels vary by model and she may already be at the maximum. There is room to go higher, and hard debugging is a case for raising it, so she does.

Suppose the answers had stayed poor after these checks, and after she had also confirmed the model with `/model` and reviewed her `CLAUDE.md` instructions. She would then run `/feedback` and describe what she expected against what she got. That submission includes the conversation transcript, which is the fastest way for Anthropic to diagnose a real regression.